Knowledge Synthesis is the skill in Anthropic's Enterprise Search plugin that combines results from multiple sources, such as chat, email and cloud storage, into coherent answers. It deduplicates information that appears across sources, attributes sources, and summarizes large result sets. The skill also scores confidence, and it bases that score on two things: freshness and authority.